An Enterprise Admin API key is the admin credential for a Claude Enterprise organization, the kind managed at `claude.ai`. It reaches what its scopes allow and nothing beyond that. A Claude Console organization, managed at `platform.claude.com`, uses different credentials with wider reach. It can use either a Console Admin API key or a token carrying the `org:admin` scope, and both of these reach the whole organization.